**Q: What skills ship in the Temporal plugin for Claude?**

Four are included: `temporal-cloud-setup`, `temporal-developer`, `temporal-ops` and `temporal-serverless`. Each one handles a different kind of job. The `temporal-cloud-setup` skill sets up Temporal Cloud and runs a sample Workflow on it. Developing, debugging and managing Temporal applications belongs to `temporal-developer`. Administering and diagnosing running Temporal Cloud or self-hosted Temporal Server environments through the CLI is the job of `temporal-ops`. The last skill, `temporal-serverless`, deploys and operates Temporal Workers on serverless compute, specifically AWS Lambda. All four appear under "What's included" in the plugin's Claude marketplace listing.